An astronomy club's observation planner divides each night among subagents for weather, targets and equipment. The volunteer who maintains it estimates each helper's consumption by counting the characters it prints, and can't tell which helpers are still busy. Claude Managed Agents (beta) records such details on the thread, the per-subagent event stream in a multiagent session. GetThread retrieves one:

```http
GET /v1/sessions/{session_id}/threads/{thread_id}
x-api-key: <key>
anthropic-version: 2026-10-21
anthropic-beta: managed-agents-2026-04-01
```

The returned thread carries `usage`, `stats` and `status`, which replace the character count and the guesswork. It also includes `parent_thread_id` and an `agent` snapshot. In Python or TypeScript the volunteer calls `client.beta.sessions.threads.retrieve`, after getting the threads from the paginated `client.beta.sessions.threads.list`.